**Q: If I archive an agent, its schedule just pauses and I can resume it later, right?**

No. On a self-hosted Claude Managed Agents server, archiving an agent causes the server to archive any scheduled deployment that uses it. To get the schedule back, you create another scheduled deployment with an active agent.

Pausing is triggered by different events. The server pauses a scheduled deployment when something that it uses, such as an environment or a vault, is archived or missing, and a blocked MCP server host pauses it too. In those cases the scheduled deployment's creator fixes the error and unpauses it. So archiving a vault pauses the schedule, while archiving its agent archives it.